**Strict mode against invented tool parameters**

Strict mode, enabled by adding `strict: true` to a tool definition in the Claude API, is the fix when Claude supplies a parameter that does not exist in the tool's schema. The likely cause of an invented parameter is model over-generation on a tool that runs without strict mode. One condition applies: the schema has to be within strict mode's supported subset before `strict: true` can be used.